**An advisory token figure for a whole agent run**

Long-running agents raise a question that a single reply does not: how many tokens should the complete job take? Claude Platform lets a developer give Claude a figure that spans the full agentic loop, so that the model can regulate itself over the course of a long agentic task. The figure is advisory in nature. This feature is named task budgets, and it is distinct from `effort`, which controls how many tokens Claude spends when responding.